Every Thursday, a pub-quiz app spins up a fresh agent conversation to host that night's game. Months in, the developer wonders whether the old rounds clear themselves out or whether she is piling up finished games.

They stay. In Claude Managed Agents (beta header `managed-agents-2026-04-01`), each game runs as a session, an agent instance within an environment that keeps conversation history. Sessions are stateful resources, and their transcripts persist until you delete them. If she wants last month's quizzes gone, she has to delete them herself.

Managed Agents sessions are also not eligible for zero data retention (ZDR). There is one exception: self-hosted Managed Agents under Legacy ZDR. Unless her setup is that self-hosted Legacy ZDR case, she should plan on the transcripts being retained and add a deletion step to her weekly cleanup routine.